How does a newly released Claude model become available as a Swift constant for Apple's Foundation Models framework? It ships in a release of the package as a new constant that mirrors the API model ID, the way `.opus5` mirrors `claude-opus-5`, and that includes the model's capabilities. The current list is visible in Xcode under `ClaudeModel`, the identifier type of the beta package Claude for Foundation Models.